Model names stay unchanged when Python code moves from the `Anthropic` client to Claude served through Google Cloud. A string such as `claude-haiku-5-5` needs no renaming or translation, because the Google Cloud route uses Anthropic's own first-party model identifiers. This holds for `AnthropicGoogleCloud`, the class in the Anthropic Python SDK that connects to Claude Models on Google Cloud (Anthropic managed).